Austin Lau's rule of thumb separates Claude chat from Claude Cowork by what the user needs. Chat suits anything that fits in a few exchanges, like a question, an explanation, a brainstorm or a gut check. Claude Cowork suits a deliverable, such as a file someone will open, a deck someone will present, or a spreadsheet to be sorted. Lau, growth marketing lead at Anthropic, also recommends Claude Cowork for anything multi-step, anything touching more than one file, file type or app, and anything described as a task rather than a question.